Managing secrets in 1Password Developer Environments from Claude is the job of a component called `1password-environments`. Alongside it comes a second component, `1password`, which is described as running on the user's own computer. These two pieces together are what the Claude marketplace lists as the contents of the plugin named 1Password Developer Tools.